An alert for a fleet-maintenance copilot on Claude Fable 5.1 fires whenever the Claude API's diagnosis header says `compaction_summary`. It misses many affected conversations, although every one passes through the same summarize-old-turns, keep-recent-turns function.

The header names preserved-thinking prefix breaks, cases where history changed before a replayed `thinking` block. For a summary-plus-tail compaction, its `pattern` word depends on how much was removed. The same code path can report `tail_kept`, `compaction_summary`, or `unknown` with `kind=blocks_replaced` on different conversations, so matching one word is unreliable.

The developer should identify this cause by the kind, `blocks_removed` or `blocks_replaced`, read together with the attribution lines that the `prefix_diff.py` script prints when comparing requests. Lines such as `messages[i..j] removed` or `messages[i..j] replaced by 1 message(s)` show what the compaction function did.